**Briefing: operational guidance in skills generated by data-context-extractor**

*Subject.* The data-context-extractor skill in the data plugin of Anthropic's anthropics/knowledge-work-plugins repository comes with a template for company-specific data analysis skills. This briefing covers what the template says about stale data, errors, access and query performance.

*Checking how current a table is.* Data Freshness lists every covered table with its update frequency and typical lag. It also offers a direct check, which returns the latest value of the table's date column:

```sql
SELECT MAX([DATE_COLUMN]) as latest_data FROM [TABLE]
```

*Handling problems.* Troubleshooting is made up of Common Mistakes, Access Issues and Performance Tips. A common mistake is written as a name, an explanation and the correct approach. Access Issues has two entries: a workaround for permission errors on a given table, and an alternative approach for PII-restricted columns.

*Performance.* The template supplies three tips:

```markdown
- Filter by `[PARTITION_COLUMN]` first to reduce data scanned
- For large tables, use `LIMIT` during exploration
- Prefer `[AGGREGATED_TABLE]` over `[RAW_TABLE]` when possible
```

The second tip applies to large tables during exploration, and the third is qualified by "when possible".

*Why the brackets matter.* The template's Customization Notes tell Claude to add specificity, reasoning that specific column names and values are more useful than generic advice. They also call for real examples, meaning sample queries built on actual table and column names. In a finished skill, the freshness query names the company's own date column and table, and the performance tips name its partition column, aggregated table and raw table.